# How to share your Claude plugin with named colleagues

This procedure applies on Claude Team and Enterprise plans, to a plugin that you created or uploaded yourself. You can complete it without an Owner, since a direct share involves no publishing and no review.

**1. Find the plugin.** In claude.ai or the desktop app, go to your plugins list at `claude.ai/customize/plugins/yours`.

**2. Select Share.** Open the plugin and use **Share** at the top of its page. The plugin's menu in the list carries the same **Share** item.

**3. Add people.** Enter each person by name or by email address.

**4. Confirm the share.** Every person you named gets the plugin in their own list of plugins.

## Who you can add

- **Members of your organization.** These are the people that **Share** reaches.
- **Someone who isn't a member yet.** Typing their email address first invites them to join your organization. This holds only where your organization lets members send invitations.
- **A user group.** This option exists on Enterprise plans, and only where an Owner has turned on **Share with groups**. Anything that reaches a person solely through a group stays turned off until that person turns it on.

## Sending a link afterward

The share dialog has a **Copy link** control. It normally copies a link to the plugin's page, and only the people you've shared the plugin with can open it, so add someone before you send them the link. The behavior changes when a published copy of the plugin is available to everyone in your organization: **Copy link** then gives you a link to that published copy, and any member of the organization can open it.